How much room is left before Claude starts refusing calls? A developer at a wind-farm operator wants a gauge on the ops dashboard, so that batch jobs can ease off early.

The Claude Compliance API reports this itself. After the API key authenticates, responses include three standard headers:

- `anthropic-ratelimit-requests-limit`: the request budget per minute.
- `anthropic-ratelimit-requests-remaining`: what the current window still allows.
- `anthropic-ratelimit-requests-reset`: the RFC 3339 time at which the full budget comes back.

The gauge can plot remaining against limit, and jobs can slow down as it drops, before any 429 arrives.

Two kinds of response need separate handling. Those from the Security posture endpoint, and from the remote session list called with `order_by=updated_at`, can describe that request's own limit in place of the shared budget. Mixing their values into the gauge would misstate the shared allowance.